When summaries from Claude turn out too wordy or leave out needed points, the Claude Cookbook summarization guide of August 7, 2024 suggests changing the prompt to target that particular weakness in conciseness or completeness. It also advises carrying forward what worked early: placing several examples in the prompt gave strong initial results, so this should be combined with the guide's advanced techniques. The name for that example-based approach is multi-shot prompting.